Scattering IF formulas through every projection row, as in `=E29*(1+IF($B$6=1,$B$10,IF($B$6=2,$C$10,$D$10)))`, is the pattern to avoid in a scenario-based discounted cash flow (DCF) model. The alternative keeps scenario logic in one consolidation column (for example "Selected Case") fed by the scenario blocks, so a revenue projection becomes `=E29*(1+$E$10)`, with `$E$10` holding Year 1 growth. Easier auditing, a cleaner model and the prevention of formula errors are the reasons given by the dcf-model skill in Anthropic's financial-services repository, which instructs Claude to work this way.